**I've been shipping on the Claude API for a while and I'm now writing our team's conventions for how we name models in config files. Before I decide anything, is there an official explanation of how Claude's model naming works?**

Yes. Claude Platform has a page titled "Model IDs and versioning", at https://platform.claude.com/docs/en/about-claude/models/model-ids-and-versions. It explains three things your conventions will touch: how model IDs work, how aliases work, and how pinned snapshots work. Read it before settling on a rule.

Your config should also allow for the ID of one model varying by platform. Claude Mythos 5, which requires verification, is `claude-mythos-5` on the Claude API, Microsoft Foundry, and both the Google managed and Anthropic managed versions of Claude Models on Google Cloud. On Amazon Bedrock it is `anthropic.claude-mythos-5`.